**Gathering the data for a transaction-focused company profile**

To collect what a banker's company profile needs, Claude is directed through six data requests in order. It first identifies and profiles the company, then pulls segments and financials, and then valuation and comparable companies. The fourth request covers the company's own acquisitions and divestitures in the last 5 years, the fifth looks for comparable transactions if the data allows, and the sixth covers relationships and ownership. These are starting points: "Break apart and follow up if results are incomplete." The sequence is the query plan in the IB/M&A reference of the tear-sheet skill in S&P Global's partner-built plugin.